Suppose a document measured 10,000 tokens before a Sonnet upgrade. An increase of approximately 30% would put the same document near 13,000 tokens afterward, although the real figure would depend on the content and workload shape. Growth of this size, with no edit to the text, was the effect of the new tokenizer introduced with Claude Sonnet 5 (`claude-sonnet-5`) at its June 30, 2026 launch.